**Q: When does Claude stop and ask me things while running single-agent-loop? And why doesn't it just decide for itself?**

Anthropic's single-agent-loop skill, from the anthropics/single-agent-loop-kit repository, sets four check-in stops: after the audit, before a paid run that no earlier check-in covered, after the baseline, and after each change once it has been compared. A change is one row of the worklist, such as one subagent folded, one pair merged or one subagent turned into a tool, so there is one check-in per row and not one per edit inside it.

At these stops the person decides and Claude recommends. The skill's reason is that the person knows things the code does not: who owns an agent, which failures hurt, and what is about to change.